An HTTP 400 response while adding a service account to a workspace through the Claude API can mean that the target workspace is archived, since archived workspaces return that status. A request also fails if the service account itself has been archived, as such accounts are rejected and cannot join a workspace. Both restrictions apply to the beta Create Service Account Workspace Member endpoint, `POST /v1/organizations/workspaces/{workspace_id}/service_accounts`.